**Thirty-day retention applies even when the model only gives advice**

A developer might assume that a retention rule concerns only the executor, the model that carries out the task. With the beta advisor tool on Claude Platform, the consulted model counts too. Choosing Claude Opus 5.6 as advisor brings a 30-day data retention requirement, waived only for organizations that qualify to use it with zero data retention, and unmet requirements make the request fail. Models under this rule are called Covered Models, and they are the stated limit on the tool's zero data retention eligibility.